# Migration plan: moving an older computer use integration to `computer_toolset_20260801`

Computer use gives Claude screenshot, mouse and keyboard control of a desktop. Two tool versions predate the current toolset, `computer_20250124` and `computer_20251124`, and an integration written for either can migrate. The beta headers listed for computer use are `computer-use-2025-01-24` and `computer-use-2025-11-24`.

**Step 1: check the model first.** Claude Opus 4.7, Claude Opus 4.6, Claude Sonnet 4.6 and Claude Opus 4.5 support computer use only through `computer_20251124`, with a beta header, so an integration that stays on one of them cannot adopt the toolset. Other models force the move: Claude Opus 5.5 on the Claude API, for example, answers any earlier version with a 400 error.

**Step 2: declare the toolset.** One entry exposes 17 member tools, which are individual actions such as `zoom`, `type`, `left_click` and `screenshot`. This Python SDK request needs no beta header:

```python
client = anthropic.Anthropic()

response = client.messages.create(
    model="claude-opus-5-6",
    max_tokens=1024,
    tools=[{"type": "computer_toolset_20260801"}],
    messages=[{"role": "user", "content": "Open the calculator app."}],
)
```

**Step 3: route calls by member.** Each `tool_use` block puts the member in `name` and carries `"toolset_name": "computer"`. Expect several blocks in a single turn, which is called a batch action. Your application runs all of them in your own environment and returns one `tool_result` block for each.

**Step 4: decide who handles the calls.** You can keep handling them in your own code. You can also start from a partner's integration, or from the computer toolset class that the Python and TypeScript SDKs offer in beta.